**HTTP verb methods on the client**

HTTP verb methods, including `client.get` and `client.post`, are available on an Anthropic TypeScript SDK client for calling undocumented endpoints. The first argument is the endpoint's path. The second holds options, where `body` supplies the request body and `query` supplies the query parameters.

```typescript
const client = new Anthropic();

await client.post("/some/path", {
  body: { some_prop: "foo" },
  query: { some_query_arg: "bar" }
});
```

Options set on the client, retries among them, are respected for requests made this way.